A refresh call that worked last month and fails today is one sign that a developer has moved past the basic flow for signing in with Claude (beta). That basic flow is enough when a user's details are needed only at sign-in. Keeping refresh tokens, revoking a single user's access once a token has leaked, or confirming to a user whether their Claude account is linked to the app all involve the lasting link Anthropic records, known as the sign-in connection.